A data steward is writing down the software requirements for a shared analysis project so that collaborators can reproduce it, and he needs the oldest acceptable release of each package. The environment reference in the scvi-tools skill of Anthropic's Bio-Research plugin advises pinning versions for reproducibility and lists six minimums, each with a note.

The minimum for scvi-tools is 1.0.0, which is required for the current API. For scanpy it is 1.9.0, noted for HVG selection improvements, and for anndata it is 0.9.0, noted for improved MuData support. The torch minimum is 2.0.0, for performance improvements. Two packages are tied to particular models: mudata 0.2.0 is required for MultiVI, and scvelo 0.2.5 is required for veloVI.

The reference's pinning command covers the first four:

```bash
pip install \
    scvi-tools>=1.0.0 \
    scanpy>=1.9.0 \
    anndata>=0.9.0 \
    torch>=2.0.0
```